An archive is digitizing thousands of museum catalog cards by submitting them to Claude as a batch, with a JSON schema on each request. The developer has retry code from her live endpoint and plans to port it so that she can resubmit cards whose schema couldn't be compiled right away.

JSON outputs, the structured outputs feature that makes Claude's response follow a schema, require the Claude API to compile the schema before Claude runs. Two errors can arise at that step: a 429 `rate_limit_error` with the code `schema_compilation_rate_limit_exceeded`, when the organization's share of compile time is used up, and a 529 `overloaded_error`, when the API is busy compiling schemas.

Inside a batch, the API handles these itself and keeps retrying the request until the batch expires. Her code doesn't need to resubmit for them while the batch is running.